Four services power an online auction house, and each team worries about how Claude calls will fit the way its code handles waiting and cancelling. The listing tool mixes blocking scripts with async code, the bidding backend chains futures, the search gateway abandons work when a visitor leaves, and a new pricing service is async throughout.

Anthropic's client SDKs follow each language's own idioms. For the listing tool, the Python SDK has both sync and async clients, plus Pydantic models. The bidding backend uses the Java SDK, which does async through `CompletableFuture` and follows the builder pattern. In the search gateway, the Go SDK offers context-based cancellation along with functional options. The pricing service takes the Rust SDK, which has an async client with typed requests and errors and is in beta.